**MCP Tasks and long-lived connections**

MCP Tasks, the Model Context Protocol extension for asynchronous operations, removes the need for a long-lived connection while slow work runs. A blocking request occupies its connection for the entire operation, and many clients and transport intermediaries enforce timeouts, so blocking becomes impractical once an operation lasts more than a few seconds. Under MCP Tasks the server answers with a task handle, and the client checks back through separate `tasks/get` requests.